The settings screen of a chess-coaching site needs a dropdown that controls how hard the game-annotation assistant works. A first draft offered "light", "normal" and "deep", which the developer planned to send straight to the API.

Those labels have to be mapped to real values. In Claude Managed Agents (beta), the setting is the agent's effort level, the `effort` field inside the `model` object. It accepts five level strings: `low`, `medium`, `high`, `xhigh` and `max`. An object form such as `{"type": "high"}` is accepted too. To set it, `model` must be passed as an object, not as a bare ID string. This Python call creates an agent on `claude-opus-5-6` at high effort:

```python
agent = client.beta.agents.create(
    name="Game Annotator",
    model={"id": "claude-opus-5-6", "effort": "high"},
    system="You annotate chess games for students.",
)
```

Writing `"effort": {"type": "high"}` in that object selects the same level.